**Python SDK: `client.messages.create` with a cited custom content document**

`client.messages.create` in the Anthropic Python SDK sends a custom content document for citation when the user message contains a `document` block with a `content` source and `"citations": {"enabled": True}`. Each text block in the source is one citable chunk. A separate `text` block after the document carries the instruction. This request uses `claude-opus-5-6` with `max_tokens=1024`.

```python
client = anthropic.Anthropic()

response = client.messages.create(
    model="claude-opus-5-6",
    max_tokens=1024,
    messages=[
        {
            "role": "user",
            "content": [
                {
                    "type": "document",
                    "source": {
                        "type": "content",
                        "content": [
                            {"type": "text", "text": "First chunk"},
                            {"type": "text", "text": "Second chunk"},
                        ],
                    },
                    "title": "Document Title",
                    "context": "Context about the document that will not be cited from",
                    "citations": {"enabled": True},
                },
                {"type": "text", "text": "Summarize this document."},
            ],
        }
    ],
)
print(response)
```